Claude Sonnet 5.6 and Claude Opus 5.6 share their dates: reliable knowledge and training data cutoffs of October 2026, and retirement no sooner than December 21, 2027. Claude Fable 5.2 and Claude Haiku 5.5 both have June 2026 cutoffs, but they part on retirement, which comes no sooner than November 9, 2027 for Fable 5.2 and October 7, 2027 for Haiku 5.5. Anthropic commits to these retirement dates only on the platforms it operates.